**Q: Our company has about a dozen people who want to use Claude together. Should I just buy Max for everyone?**

Max isn't the plan aimed at that situation. The Claude Max plan is a paid plan for individual consumers, meaning one person subscribing for their own use. An organization that wants to use Claude with a team should look at the Team and Enterprise plans instead. If you personally want a paid individual subscription, Max is an option, and you can sign up for it at claude.ai. For the group of colleagues you describe, though, Team and Enterprise are the plans to compare.